**We standardized on Claude Sonnet 4.6 a while back. Can it run a dream, and what else could I pick?**

Claude Sonnet 4.6 is supported. Dreams, the research-preview Claude Managed Agents jobs that curate an agent's memory store from past sessions, accept thirteen models on the Claude API:

- **Fable:** Claude Fable 5.2, 5.1 and 5
- **Opus:** Claude Opus 5.6, 5.5, 5, 4.8 and 4.7
- **Sonnet:** Claude Sonnet 5.6, 5.5, 5 and 4.6
- **Haiku:** Claude Haiku 5.5

You name your choice in the `model` parameter at creation, as in this Python call:

```python
dream = client.beta.dreams.create(
    inputs=[
        {"type": "memory_store", "memory_store_id": store_id},
        {"type": "sessions", "session_ids": [session_a, session_b]},
    ],
    model="claude-sonnet-4-6",
    instructions="Focus on coding-style preferences; ignore one-off debugging notes.",
)
```